**Rewritten history, older model, still a success**

Picture a harness that rewrites an early user message and, on the same call, sends the conversation from Claude Fable 5.1 down to Claude Fable 5. It has set `prefix_mismatch_behavior` to `"error"`, the mode meant to make history edits loud on the Claude API. The call nevertheless comes back with status 200, as of 2026-09-03, and it would under `"drop_block"` too. This case, where replayed `thinking` blocks meet both changes together, is a downgrade combined with an edit.